To have the Claude for Microsoft 365 add-in send additional headers with every request to Claude, a Claude for Government administrator enters them on the admin portal's **Config** page. Once saved, the headers are hidden, but they are delivered to each member's add-in. No extra headers are configured until someone adds them. The setting for this is **Request headers (Claude for Microsoft 365)**.